# Claude in Front-Office Research and Diligence: An Overview

Anthropic's guide "The AI investment firm" describes how analysts and deal teams in the front office use Claude for research and diligence. Claude acts as the first reader across a team's coverage universe, meaning the body of material on the companies and deals the team follows. The guide lists six kinds of material: filings, transcripts, broker notes, expert calls, data rooms and the firm's own research history.

Reading is only part of the role. According to the guide, Claude can also update models, pull the data it needs through connectors (links between Claude and other systems that hold data), and run scheduled tasks overnight.

The guide groups the work into four main use cases:

1. **Updating and building models in Excel**, which covers the workbooks that analysts and deal teams maintain.
2. **Processing events overnight**, with earnings night as the example.
3. **Researching the team's archives**, which draws on internal documents and vendor data.
4. **Conducting deep research, diligence and red-teaming**, where red-teaming means arguing against the team's own view.

Anthropic states the outcome in terms of coverage: analysts and deal teams can cover more names and more deals. Two specific results accompany that claim. After an earnings release or another company event, Claude updates the model and drafts a first-take note that the analyst reviews before the market opens. Analysts can also search the notes and models that their team produced in the past.